**Q: Logs from our EFS setup on Amazon Bedrock show IDs beginning with `bewo_`, `uprof_` and `elst_`. Which is which?**

Each prefix marks a different Anthropic object that a platform handles while onboarding an end customer (a customer to whom it serves Claude) to Enterprise Frontier Safeguards (EFS):

* `elst_` is an eligibility list. You fetch the newest one's ID and cite it when attesting that the end customer is on the list.
* `uprof_` is a user profile, which identifies the end customer to Anthropic. An example is `uprof_011CZkZCu8hGbp5mYRQgUmz9`.
* `bewo_` is the ID in a successful response to the request that links the end customer's Bedrock project to their user profile.

They appear in that order during onboarding: the list comes first, the profile second, and the link last.